**Troubleshooting: a Claude plugin installed, but parts of it are missing or doubled**

A plugin is a folder that bundles components such as skills, agents, hooks, and MCP connectors. Each Claude app treats those components in its own way, which explains the following symptoms.

**The connector's tools work in Claude Code but not in claude.ai chat or Cowork.** Claude Code connects directly to a remote MCP server listed in the plugin's `.mcp.json`. Chat and Cowork need a step from the user. Open the plugin's page, find the server under **Connectors**, add or connect it, and sign in through the server's OAuth flow.

**A member of a Team or Enterprise organization doesn't have the connector yet.** On those plans the setup has two stages. An Owner adds the connector for the organization, and each member then connects to it with their own account. Check whether an Owner has completed the first stage.

**Agents or hooks do nothing in chat, and no error appears.** This is expected. Cowork and Claude Code load agents and hooks, and chat ignores them silently. The exception is a conversation with the unified Claude experience, which combines chat and Cowork.

**The same tools appear twice.** Someone who has both a connector from Anthropic's directory and a plugin for the same server sees one set of tools when the URLs match. If the server is already listed in the directory, the plugin's author should put that same URL in `.mcp.json`.